Owners are subject to Claude Tag read-only mode just as other people are. When an organization owner makes a manual change of a restricted kind in claude.ai or Slack, such as turning Claude off, the change is refused. What an owner does hold is control of the mode itself, which can be turned off in claude.ai. The mode accompanies the Claude Tag API, a beta available to Claude Enterprise organizations only.